**`clsm_`** is the prefix of message identifiers in transcripts from the Claude Compliance API's local session messages endpoint. The `id` of a message is stable for as long as its turn is retained, and it does not change when older turns age out of the organization's retention period. The `retention_elapsed` placeholder, the single message standing in for turns past the retention boundary, has an identifier distinct from every retained turn's. That placeholder identifier changes only when further turns age out.